A wedding planner leaves each venue call with promises to keep: send the seating chart, confirm the florist, check the deposit. Her quick jottings live apart from the recordings, and some follow-ups get lost between the two.

Two abilities in the Wispr Flow integration for Claude apply. The first is task tracking: Claude can create, update and search action items, which the Claude marketplace listing presents as a way to keep follow-ups from slipping. The second concerns scratchpad notes, the notes kept in Wispr Flow. Claude can search and reference them alongside the user's meeting history.

After connecting Wispr Flow, the planner can ask Claude to create an action item for the seating chart, update it later, and search for other action items about the same wedding. She can also ask what her scratchpad notes say about a venue next to what was said on the call.